Debugging an agent is easier when the advice that steered it is visible. On the Claude Messages API's beta advisor tool, visibility has two conditions: the advisor model must return plaintext, and the executor model running the task must accept that advisor. Check the second condition early, since some executors work solely with advisors returning encrypted advice. A Claude Sonnet 5 executor can use `claude-opus-4-8`, a plaintext advisor, as in these Python SDK arguments:

```python
request_args = {
    "model": "claude-sonnet-5",
    "betas": ["advisor-tool-2026-03-01"],
    "tools": [{"type": "advisor_20260301", "name": "advisor",
               "model": "claude-opus-4-8"}],
}
```